**Q: Do MCP transport decisions get made behind closed doors? I'm not a member and want to follow the reasoning.**

Public discoverability is one of the measures by which the Model Context Protocol (MCP) Transports Working Group judges its success. The criterion covers three things: decisions, the status of proposals, and the supporting rationale. All three should stay publicly discoverable, either inside the working group repository, `modelcontextprotocol/transports-wg` on GitHub, or linked from it. That means some material may sit elsewhere with a link in the repository leading to it. A practical starting point is the repository's `proposals` directory, which keeps proposals and decision records.